# Code Review: A "Session Finished" Logger on the Claude Code Stop Hook

The submitted Bash command hook runs on `Stop`, the Claude Code event that fires when the main agent finishes responding:

```bash
#!/bin/bash
INPUT=$(cat)
FILE=$(echo "$INPUT" | jq -r '.transcript_path')
echo "DONE: $(tail -n 1 "$FILE")" >> ~/turns.log
```

**Comment 1: the transcript is the wrong place to look.** The file at `transcript_path` isn't guaranteed to contain the final message at Stop time on all versions. The input already has `last_assistant_message`, the text content of Claude's final response, and notification or read-aloud hooks should use it.

**Comment 2: "DONE" can be false.** The session may only be paused, waiting for background work to wake it. The `background_tasks` and `session_crons` arrays separate the two cases: they are empty when nothing is in flight or scheduled. They are present when the task registry is reachable, so a missing array shouldn't be read as an empty one.

**Comment 3: log what is pending.** Each `background_tasks` entry is one in-flight task with an `id`, `type`, `status`, and `description`. The `type` is a friendly label such as `shell`, `subagent`, `monitor`, `workflow`, `teammate`, `cloud session`, or `MCP task`, and unrecognized types fall back to the raw discriminant, so don't hard-code a closed list. Descriptions are capped at 1000 characters and show `… [+N chars]` when clipped.

Revised version:

```bash
#!/bin/bash
INPUT=$(cat)
MSG=$(echo "$INPUT" | jq -r '.last_assistant_message')

if echo "$INPUT" | jq -e '.background_tasks == [] and .session_crons == []' >/dev/null; then
  echo "DONE: $MSG" >> ~/turns.log
else
  echo "NOT CONFIRMED DONE: $MSG" >> ~/turns.log
  echo "$INPUT" | jq -r '.background_tasks[]? | "\(.id) \(.type) \(.status) \(.description)"' >> ~/turns.log
fi
```